**We run a Claude Platform organization for the API and a Claude Enterprise organization for staff. Does one customer-managed key cover the same ground in both?**

No, the reach differs. With customer-managed encryption keys (CMEK), where you supply your own key from Azure Key Vault, Claude Platform works at the workspace level. You register the key in the Claude Console and then attach it to one chosen workspace as a separate step. Claude Enterprise has no such step. There, CMEK applies to the whole organization, and you can add only one key. Either way, the commitment is permanent. A key attached to a Platform workspace or added to an Enterprise organization can't be removed or replaced later.